Half the people who try a recipe-costing app for bakeries quit at the password screen, and the bakery chains that stay ask to put the AI usage on their own bill. Many of these users already have Claude accounts.

Claude Platform OAuth addresses both complaints. People use their Claude account to approve what a product asks for, so a baker can sign up without a new password (Signing in with Claude) and a chain can pay for usage through its own Claude organization (Linked billing).

The team should weigh its status before committing. Claude Platform OAuth is a Beta Service, meaning prerelease software provided under the developer's agreement with Anthropic, such as the Commercial Terms of Service, and under the Service Specific Terms. Its endpoints, parameters, and behavior can change during the beta, and it might not be suitable for production use.